Enforcing Bluebook or local citation format, and reviewing a non-disclosure agreement (NDA) against a firm's playbook and fallback positions, are both tasks with a standard format. Work of that kind is where Anthropic's legal industry guide recommends encoding a reusable workflow so that Claude handles the task repeatably. These workflows are called skills, and the guide considers them valuable in legal work, where consistency, oversight and accuracy are not optional.